A developer who wants a starting point for a Claude Code plugin's settings file can choose among four ready-made templates: a basic configuration, an advanced configuration, a state file for an agent, and a feature flag pattern. All four appear in `example-settings.md`, at `plugins/plugin-dev/skills/plugin-settings/examples/` in the anthropics/claude-plugins-official repository on GitHub. That file is part of plugin-settings, one of the seven skills in the plugin-dev toolkit.